`$env:TUNNEL_DOMAIN` appears inside the `@"..."@` here-string (a multi-line PowerShell text literal) that becomes the proxy config in the Windows version of the MCP tunnels quickstart for Claude Platform (research preview):

```powershell
@"
listen_addr: ":8080"
tunnel_domain: $env:TUNNEL_DOMAIN
tls:
  cert_file: /data/tls.crt
  key_file: /data/tls.key
routes:
  echo: http://hello-mcp:9000
"@ | Set-Content -NoNewline -Encoding ascii -Path config/mcp-proxy.yaml
```

The Compose file comes from a single-quoted `@'...'@` here-string piped to `Set-Content -NoNewline -Encoding ascii -Path docker-compose.yaml`. Both files match their macOS and Linux counterparts.